**How to write a growth narrative under the IB Terminology Reference**

These steps follow the IB Terminology Reference, a file in the ib-check-deck skill of the pitch-agent plugin in Anthropic's anthropics/financial-services repository. The file covers wording for investment banking (IB) materials.

1. **Start from a preferred template.** The reference gives three for growth narratives: "Demonstrated track record of X% revenue CAGR", "Consistent margin expansion over [period]" and "Proven ability to generate organic growth". CAGR is compound annual growth rate. Fill X with the actual percentage and the bracket with the actual period.

2. **Replace casual growth and margin phrases.** Write "significant growth" or "X% growth" where a draft says "a lot of growth". Swap "pretty good margins" for "attractive margins" or "margins of X%". Describe a company that is "getting bigger" as "pursuing growth" or "expanding operations".

3. **Put numbers where the draft is vague.** "Some", "many" and "several" are vague quantifiers in the reference's terms, and specific numbers take their place. A phrase like "over several years" should therefore state how many years.

4. **Check each superlative for evidence.** The reference lists superlatives without evidence as a pattern to avoid and notes that "best-in-class" requires supporting data. A margin described that way needs the data to support it.

5. **Remove the first person.** "We think..." should become "Management believes..." or be rewritten in the passive voice.

As an illustration, take the draft line "We think the company is getting bigger, with a lot of growth over several years." Steps 2, 3 and 5 turn it into "Management believes the company is expanding operations, with X% growth over [period]", where the percentage and the period are then filled in.